**Required PHI checkbox: conditions and frequency**

The protected health information (PHI) checkbox is a required step that the Claude Console shows to only some organizations using Enterprise Frontier Safeguards (EFS), a beta on Claude Platform. It applies when an organization already has access to EFS and holds both a Legacy Zero Data Retention (ZDR) arrangement and a Business Associate Agreement (BAA) with Anthropic. It isn't a one-time step: it appears each time you turn on EFS for a workspace.